According to `zoom-meeting-sdk-electron`, a skill in the partner-built Zoom plugin in Anthropic's knowledge-work-plugins repository, the Electron wrapper of the Zoom Meeting SDK "is built on top of native Meeting SDK with Node addon bridges." The skill also characterizes the SDK's architecture in Electron as a service/controller/event model, which is the subject of its SDK Architecture Pattern document at `concepts/sdk-architecture-pattern.md`.